An `error` event in a Claude API stream arrives after a 200 response. For that reason the Claude SDKs never give it the error class for a status or the class for an error code. Failures of this kind are told apart by the `error.type` in the event. The CLAUDE.md file of anthropics/anthropic-sdk-typescript states this as a shared rule, and it notes that in the TypeScript SDK such an event throws a plain `APIError` with no status.